In a poetry workshop app, writers revise one piece with Claude over a long back-and-forth. The developer set things up so that earlier turns are not processed at full price again, and now wants evidence, turn by turn, that the saving is real.

The evidence is `cache_read_input_tokens` in the `usage` object of each Claude API response. It counts the tokens served from the prompt cache on that request. Those tokens are billed at a discounted cache-read price, which differs by model.

In a healthy multi-turn loop the field covers the whole prior prefix, meaning everything accumulated before the latest turn, so it grows turn over turn. With the Python or TypeScript SDK, the developer can log `response.usage.cache_read_input_tokens` on each turn and look for a rising series. A collapse, often to zero, says that the prefix broke.